At a publishing house, Henrik's lead agent hands parts of a manuscript review to other agents. He wants an admin page that shows all of those side runs, opens one for inspection, and files away the finished ones.

In Claude Managed Agents on Amazon Bedrock, a coordinator may spawn the agents on its roster as session threads, and three endpoints match Henrik's three needs:

```
GET  /anthropic/v1/sessions/{session_id}/threads
GET  /anthropic/v1/sessions/{session_id}/threads/{thread_id}
POST /anthropic/v1/sessions/{session_id}/threads/{thread_id}/archive
```

The first lists the session's threads. The second retrieves a single thread by its `thread_id`. The third archives that thread, and it is the only one of the three that uses `POST`. Every path is nested under the session, so Henrik needs the `session_id` for all three calls.